RIA Sign, the WhatsApp e-signature plugin in the Claude marketplace, lets users manage their signature requests, which it calls envelopes, from Claude. Users can track an envelope's status, send reminders, cancel envelopes, and download the signed PDF. They can also list their contacts, their templates, and their usage.